For a quick preflight check or a debugging pass on a Unity app that uses the Zoom Video SDK wrapper, the Zoom plugin for Claude offers a checklist described as taking 5 minutes. The plugin's `zoom-video-sdk-unity` skill points to it in its Operations part, where the file is named `RUNBOOK.md`.